Two teammates turned on speech input in the Claude Code CLI on the same day. Ravi saw a small reminder under the prompt for a while, and then it vanished. Elena never saw it and wondered whether her setup had failed.

Both experiences are normal for voice dictation. The input footer shows a `hold space to speak` hint when the prompt is empty, but only for the first three sessions with dictation enabled, which explains Ravi's case. The hint does not appear at all when a custom status line is configured, as Elena's is.

The hint reflects the current `voice:pushToTalk` binding, the key that triggers dictation, and updates if that key is rebound. Its text is the same in hold mode and tap mode, so it does not reveal which mode is active.